**Code review flagged my pattern matching on Claude's replies to spot "ESCALATE" or "CLOSE". It works most days. Why is the reviewer objecting?**

The reviewer has a point. Writing a regex to extract a decision from Claude's output is a clear sign that the decision should have been a tool call. Whenever you parse free-form text to recover structured intent, the structure belongs in a tool schema. With tool use in the Claude API, you could define a tool that takes the ticket action as an input. Claude's choice then arrives in a `tool_use` block as a JSON object of arguments, shaped by the schema you wrote, and your code reads the decision directly without searching sentences for keywords.